A newsroom's tools team has two private MCP servers, one for the photo archive and one for the editorial calendar. The developer wonders how Claude can address them separately when neither has a public address.

In MCP tunnels on Claude Platform (research preview), each of these is an upstream MCP server: an MCP server running in the private network that the proxy routes to. The proxy is Anthropic's routing container, deployed inside that network.

Every upstream is exposed as one subdomain under the tunnel domain. The photo archive gets one subdomain and the calendar gets another, and the proxy chooses the destination from the request's hostname. The same concept also goes by the names upstream, routed MCP server and tunneled MCP server.